Claude Desktop on Linux (beta) has two system requirements. The distribution must be Debian-based, specifically Ubuntu 22.04 or later or Debian 12 or later, and the processor architecture must be x86_64 or arm64. A different Debian-based distribution that satisfies those same requirements may run the app, but such distributions aren't officially tested.